**`event.type` in the Ruby SDK for Claude Managed Agents (beta)**

`event.type` identifies the kind of a Managed Agents session event, and in Ruby its value is a Symbol. Compare it with `:"agent.message"`; the string `"agent.message"` is the wrong form. Event loops usually dispatch on it with `case event.type`, giving each handled type an `in` branch and closing with an `else` branch for the types they ignore.

```ruby
stream = client.beta.sessions.events.stream_events(session.id)

stream.each do |event|
  case event.type
  in :"agent.message"
    event.content.each { |block| print block.text }
  else
    # ignore other event types
  end
end
```